Each weekend, a pub-quiz company generates thousands of trivia questions with Claude Opus 5.5 as bulk jobs. Some rows in its job table are marked to run in the US and the rest can run anywhere, so a script sorts them into two piles and submits two separate batches.

The sorting step isn't needed. The Claude Batch API supports `inference_geo`, the parameter that controls where model inference runs, and every request in a batch can carry its own value. One batch can mix requests set to `"us"` with requests set to `"global"`.

The usual conditions remain. The parameter works on Claude 4.6 and later models, and a workspace's `allowed_inference_geos` list limits which values it can use. A request that omits the parameter falls back to the workspace's `default_inference_geo`. US-only inference is priced at 1.1x the standard rate.